A medical director wants to test a medicine in a new disease. It has already been given to people in earlier studies, is sold in some countries, and is being tried elsewhere for other conditions. She needs that history summarized in order.

The clinical-trial-protocol skill in Anthropic's healthcare plugin has Claude do so in part C5 of the Drug Background, Prior Clinical Experience, at about 40 lines. It starts with Phase 1 studies: first-in-human work, dose escalation, the MTD (maximum tolerated dose) or RP2D (recommended Phase 2 dose), safety profile, and PK/PD (pharmacokinetics and pharmacodynamics).

Phase 2 studies follow, if any, with indications studied, efficacy signals and safety in the target population. Approved indications, if any, are listed with countries, dosing and marketed experience. Last come ongoing investigational trials in other indications, identified by NCT numbers (trial registry identifiers) from the skill's Step 1 research.